**Q: My plan for Zoom Cobrowse is to skip a backend and just sign the tokens in the browser with the SDK Secret. That's fine for this SDK, isn't it?**

No. The Cobrowse SDK get-started guide in the Zoom plugin (from Anthropic's knowledge-work-plugins repository) says to generate JWTs server-side to protect your SDK Secret, and it lists a token server for JWT generation as a prerequisite. Its example uses the Node.js `jsonwebtoken` library and signs the payload with the SDK Secret using the HS256 algorithm:

```javascript
const jwt = require('jsonwebtoken');

// last line of generateCobrowseToken, after the payload is built
return jwt.sign(payload, SDK_SECRET, { algorithm: 'HS256' });
```

The customer's web page then fetches a finished token from that server, at `/api/cobrowse-token` in the example, and passes it to the Zoom Cobrowse SDK.